**Where does `toolset_name` come from? It turned up in some Computer Use code I'm reading, and I can't place it.**

It belongs to `computer_toolset_20260801`, the Computer Use toolset on Claude Platform, which uses `toolset_name` on results. That is why you see it in result-handling code.

A few other terms travel with it. The toolset is made up of member tools, meaning the individual tools grouped inside it. It takes configs as part of its setup, and it offers batch actions. When the code you're reading mentions configs, member tools, batch actions or `toolset_name`, you are looking at the parts of a `computer_toolset_20260801` integration.